A brand voice document has to say whom the brand addresses and how its voice flexes. Identifying primary and secondary audiences, their concerns, their expertise and the way they expect to be addressed falls under Audience Awareness. Explaining how the voice changes from one context to another yet stays recognizable as the same brand falls under Tone Spectrum. Both headings come from the Brand Voice Documentation Framework that Anthropic's Marketing plugin includes in its `brand-review` skill.